**Briefing: Anthropic's results and warning on self-service analytics with Claude**

**Publication.** "How Anthropic enables self-service data analytics with Claude" is a Claude Code article that Anthropic published on June 3, 2026. Its five authors are Josh Cherry, Clement Peng, Johanne Jiao, Justin Leder and Chen Chang. They offer best practices for data teams working with large language models (LLMs), developed after meeting dozens of Anthropic's top Claude Code users and seeing many design patterns for analytics agents.

**Reported results.** At the time of publication, Anthropic said that Claude automated 95% of its business analytics queries and that accuracy was about 95% in aggregate. The company described this work as often rote and repetitive. Handing it to Claude, the authors wrote, let the data science team focus on more strategic work like causal modeling, forecasting and machine learning.

**Warning.** The authors present LLMs as an additional path to self-service analytics, one that avoids the problems of older approaches. They also caution that pointing Claude at a data warehouse and letting agents execute "can create a false sense of precision." Stakeholders in that setup are cut off from the infrastructure, documentation and expertise that used to steer them toward carefully curated datasets. The article describes the initial elation of escaping ad-hoc requests turning into dread once a team realizes this.

**Central argument.** In the authors' view, accuracy in analytics is a problem of context and verification, and not an issue of code generation.